Whenever the link between Jonas's approval dashboard and a long-running agent drops, the same thing happens: he reattaches to the session, but the permission request that was pending never reappears for anyone to answer.

The TypeScript Agent SDK handles this with `reinitialize()` on the `Query` object, which requires Claude Code v2.1.195 or later. It re-sends the `initialize` control request to the running CLI and returns a fresh result instead of the cached first-connect result. Called after a transport gap, such as reattaching after a disconnect, it makes pending permission requests reach the application's `canUseTool` callback again.

```typescript
// q is the Query for the reattached session
const fresh = await q.reinitialize();
```

Jonas also has to make the `canUseTool` callback idempotent per request ID, meaning that handling one ID twice does no harm. A request whose response was lost is dispatched again.